The settings screen of a note-taking plugin has a model dropdown and a "reason first" switch. Its developer wants the switch enabled only for models that can do it and needs an allowlist.

The feature is thinking on Claude Platform, in which Claude reasons before it answers. It is supported on these model IDs:

- **Fable:** `claude-fable-5-2`, `claude-fable-5-1`, `claude-fable-5`
- **Mythos:** `claude-mythos-5-2`, `claude-mythos-5-1`, `claude-mythos-5`, `claude-mythos-preview`
- **Opus:** `claude-opus-5-6`, `claude-opus-5-5`, `claude-opus-5`, `claude-opus-4-8`, `claude-opus-4-7`, `claude-opus-4-6`, `claude-opus-4-5-20251101`
- **Sonnet:** `claude-sonnet-5-6`, `claude-sonnet-5-5`, `claude-sonnet-5`, `claude-sonnet-4-6`
- **Haiku:** `claude-haiku-5-5`, `claude-haiku-4-5-20251001`

Two of the twenty IDs end in a date, which the allowlist should copy exactly. A cost hint beside the switch should use the selected model's output price, since thinking tokens are billed as output tokens and have no separate rate.